Users of a chemistry study chatbot describe an odd pattern. After one answer gets cut off, their follow-up questions are declined as well, even simple ones. The developer's code appends every turn to the history and sends it all to the same Claude model on each request.

The cut-off answer was a streaming refusal, meaning that a safety classifier stopped the response while it streamed. A declined turn affects the rest of the conversation. As long as it remains in the history, later requests to the same model keep getting refusals. The repair is to stop carrying that turn forward: when a Messages API stream ends with `stop_reason` `"refusal"`, the chatbot removes the declined turn from its stored history before sending the next request, and it doesn't save the partial answer.